**`k8s:ns` and `k8s:sa` selectors**

`k8s:ns` and `k8s:sa` select a pod by namespace and Kubernetes service account, the typical pair when registering a pod in SPIRE for Claude API access through Workload Identity Federation:

```bash
# NODE_UID: kubectl get node <node-name> -o jsonpath='{.metadata.uid}'
spire-server entry create \
  -spiffeID spiffe://prod.example.com/ns/inference/sa/worker \
  -parentID spiffe://prod.example.com/spire/agent/k8s_psat/prod-cluster/NODE_UID \
  -selector k8s:ns:inference \
  -selector k8s:sa:worker
```

`-spiffeID` is the identity the pod receives. The `-parentID` here is one node's auto-generated agent ID. For cluster-wide registration, use a node alias as the parent, which lets the entry match workloads on every node.